The restock skill in Anthropic's Small Business plugin, found at `small-business/skills/restock` in the anthropics/knowledge-work-plugins GitHub repository, has a fallback path that accepts a sales CSV plus a stock count as a fully supported input. Its reasoning is that many businesses count stock on a clipboard, and that count is legitimate data. Sales velocity, stockout dates, reorder sizing, the purchase order and the vendor email come out the same on this path. The entry for the books becomes an import file.